How does an agent's configuration on Claude Managed Agents (beta) measure up to the "Secure your Managed Agents deployment" guide? A read-only check answers that by looking at the agent's settings without changing them. It is offered by the `claude-api` Agent Skill as bundled with Claude Code, under the subcommand `managed-agents-secure`:

```text
/claude-api managed-agents-secure
```